What a connector returned is sometimes stored in a file, in organizations where Claude passes connector text that way. The Compliance API's remote (cloud) session transcript for a Claude Enterprise organization then shows the path and a short preview in the `tool_result`. The saved text may be absent, one cause being a result too long to display in the conversation. When present, it comes last in the block, in one or more entries that each begin with the line `[Text from file <path>]`.